The draft-content skill, from Anthropic's marketing plugin in the anthropics/knowledge-work-plugins repository, tells Claude to present the draft with clear formatting and then add three things: a brief note on the brand voice and tone applied, any SEO recommendations (for web content), and suggestions for next steps such as "Review with your team", "Add customer quotes" or "Pair with a visual". Claude then asks: "Would you like me to revise any section, adjust the tone, or create a variation for a different channel?"